**Q: Do I need a new monitoring tool to see how my team uses Claude through Bedrock? We already have CloudWatch.**

CloudWatch already receives the logs. Claude in Amazon Bedrock, served on the `bedrock-mantle` endpoint, emits logs to two AWS services, CloudWatch and CloudTrail, so you can monitor usage in both.

As for how much history to keep, Anthropic recommends holding activity logs on a rolling basis of at least 30 days. That window has two stated purposes: understanding usage patterns and investigating potential issues. Thirty days is the recommended minimum, so a longer rolling period also meets the advice.